The `zoom-meeting-sdk-windows` skill of the partner-built Zoom plugin for Claude makes three points about building a custom UI with the Zoom Meeting SDK for Windows. The custom UI interface has 13 required virtual methods. The SDK's rendering involves child HWNDs (Windows window handles) and D3D. And the developer has to choose between two approaches, SDK-rendered and self-rendered, the latter using raw data. Each point links to its own guide within the skill.